The shared limit of the Compliance API, 600 requests per minute for each parent organization, is not the only limit. Four kinds of request face an extra one on top of it:

* Remote session endpoints (cloud-run sessions): a second request budget.
* The remote session list with `order_by=updated_at`: a lower limit for that order.
* The Security posture endpoint: a lower limit of its own.
* Project and file deletes in the new projects experience: a delete budget.

Local session endpoints, which cover sessions run on users' machines, count only against the shared limit.